Two failures escape the C# Claude SDK's widest exception class. A connection that drops during a stream raises .NET's `System.IO.IOException`, and a client timeout, where the SDK stopped waiting, raises `System.Threading.Tasks.TaskCanceledException`. Other failures have SDK classes. A connection failing ahead of any response is `AnthropicIOException`, stream error events are `AnthropicSseException`, and error responses are `AnthropicApiException`. To take those last two together, use `AnthropicServiceException`. The widest class, which catches all of these SDK errors, is `AnthropicException`.